**Change request template: replacement of the transparency log's ECDSA key**

**Scope.** Verification jobs for the organization's Access Transparency transparency log (beta), the signed append-only event record served by the Compliance API.

**Trigger.** A planned new key shows up in Anthropic's published key fingerprints table. The notice is at least 30 days ahead of the key's first checkpoint signature. In a planned rotation the key is also visible in `log_keys` from `GET /v1/compliance/transparency_log/keys` during that time.

**Fields to fill in.** New key hash, full SHA-256 fingerprint, switch date.

**What Anthropic does on the switch date.** All three steps share one date:

1. The new key begins signing checkpoints, the notes that commit to the log's contents.
2. An `axt-verify` release containing the new key comes out.
3. Each organization's latest checkpoint is reissued under the new key, even for a log with no new entries.

**Task A: jobs that run `axt-verify`.** Schedule the upgrade for the switch date itself.

**Task B: verifiers we maintain.** Add the new fingerprint and its switch date in advance of that date.

**Risk.** Every `axt-verify` release ships with its keys built in and reads none from the API. A job on a release without the key in use will stop with exit status `1` until the matching release is run. Step 3 means that a quiet log gives no exemption.

**Acceptance.** The `axt-verify` failure, if one appeared, is gone after a run of the matching release, and our own verifier accepts the reissued checkpoint.

**Cleanup.** Keep the old key so that saved checkpoints continue to verify. Anthropic leaves retired keys in the fingerprints table along with their service dates.